**Our owner swears she made a "tag" called `team` in claude.ai, yet the Admin API keeps talking about "tag keys". Did she create the wrong thing?**

She created the right thing. The two names describe one object in the Claude Enterprise project tags beta: the category that you report on is a tag key in the Admin API, and claude.ai shortens that to "tag". So her `team` tag is the tag key `team`, in the same way that `cost_code` could be one. The value is the specific code placed under the key, such as `research` for `team` or `CC-4410` for `cost_code`. A complete project tag is both parts together, the key and its value, attached to a claude.ai project.